Not every Claude model performs the same way: capabilities and performance characteristics vary across Anthropic's range. A developer whose product-search assistant answers too slowly can therefore list what the feature requires, both in speed and in output quality, and find the model that best fits those requirements. This step, choosing the right model, is one of the most direct ways to lower latency on the Claude API.